# Worked example: following a `get_forecast` call in Kotlin

This example traces the `get_forecast` tool of the Kotlin Model Context Protocol (MCP) weather server, which reads US forecasts from the National Weather Service API.

**Declaring the input.** The MCP Kotlin SDK describes parameters with `ToolSchema`. Both coordinates get a separate `putJsonObject` with a `type` and a `description`, and both are listed as mandatory.

```kotlin
inputSchema = ToolSchema(
    properties = buildJsonObject {
        putJsonObject("latitude") {
            put("type", "number")
            put("description", "Latitude of the location")
        }
        putJsonObject("longitude") {
            put("type", "number")
            put("description", "Longitude of the location")
        }
    },
    required = listOf("latitude", "longitude"),
),
```

**Reading it in the handler**, the lambda passed to `server.addTool`:

```kotlin
val latitude = request.arguments?.get("latitude")?.jsonPrimitive?.doubleOrNull
val longitude = request.arguments?.get("longitude")?.jsonPrimitive?.doubleOrNull
if (latitude == null || longitude == null) {
    return@addTool CallToolResult(
        content = listOf(TextContent("The 'latitude' and 'longitude' parameters are required.")),
        isError = true,
    )
}

val forecast = httpClient.getForecast(latitude, longitude)
CallToolResult(content = forecast.map { TextContent(it) })
```

Numbers come out of `request.arguments` through `doubleOrNull`, where a string parameter would use `content`. Null is possible in both cases.

**Case A: `longitude` is absent.** The null check fires, `return@addTool` exits early, and the caller receives the message flagged with `isError = true`.

**Case B: both values arrive.** `getForecast` requests `/points/$latitude,$longitude`, takes the URL in `properties.forecast`, and fetches that URL for its `periods`. Both responses are decoded with `.body<T>()` into `@Serializable` data classes. `ForecastProperties.periods` defaults to `emptyList()`, and value fields of `ForecastPeriod` such as `temperature: Int?` default to `null`.

**Case C: the points response has no forecast URL.** The helper fails with "No forecast URL available" and makes no second request.